`mcp.allowed_hostnames` (`CMA_MCP__ALLOWED_HOSTNAMES`) holds the exact hostnames of the MCP servers that a self-hosted Claude Managed Agents server can connect to. It has no default, and leaving it unset means no MCP connections at all. A host can appear in one of two forms: by itself, which permits every port, or as a separate `host:port` entry for each port. Mixing both forms for the same host prevents the server from starting.